Asking Claude to fix every finding that remains open after a `/code-review` run takes a single click in Claude Desktop's Code tab, provided the session is a local, SSH, or WSL one. In those session types the review results are laid out file by file on a card in the conversation. That card is named **Code review**, and the button to click on it is **Apply fixes**.